Plant labels at a garden center print the common name first, then the Latin name, then whether the plant needs full sun. The PHP script that prints them loops over the JSON that `claude-opus-5-6` extracts from supplier emails, so its author cares about the sequence in which fields come back.

The script relies on structured outputs, the stable Claude API feature that makes Claude's response follow a JSON schema sent with the request. Property order is a topic of its own in the structured outputs schema rules, next to supported JSON Schema features, complexity limits and schema compilation. The author should read those rules before depending on any field sequence.

With the PHP SDK, the schema is an associative array passed to `$client->messages->create()`, and the response's text block is decoded with `json_decode()`:

```php
outputConfig: OutputConfig::with(format: JSONOutputFormat::with(schema: [
    'type' => 'object',
    'properties' => [
        'common_name' => ['type' => 'string'],
        'latin_name' => ['type' => 'string'],
        'full_sun' => ['type' => 'boolean'],
    ],
    'required' => ['common_name', 'latin_name', 'full_sun'],
    'additionalProperties' => false,
])),
```